**What comes back after writing or deleting a project doc**

After a write to a project in the TypeScript Agent SDK, the result names the `path`, supplies a `doc_uuid` string and reports a required boolean called `replaced`. The boolean `present_to_user` and the string `local_path` are optional extras on that same result. After a deletion, the result holds the `path` together with a required boolean, `deleted`, and has no `doc_uuid`. These are the `ProjectsOutput` variants of the `Projects` tool whose `method` values are `project_write` and `project_delete`.